**Conversation data on Claude Team and Enterprise plans**

Data that a person sends to Claude on a Team or Enterprise plan is kept in two ways, and questions about deletion are easier to answer once the two are separated.

The first is the conversation history. While someone uses a Team or Enterprise plan, their prompts (the messages they write to Claude) and their conversations are maintained in the product. The purpose is that the user can see their conversation history in the product. The user has a control over this view: deleting a chat removes it from the visible history.

The second is backend retention. Apart from the history that appears on screen, Anthropic also retains data in its backend systems. A user looking at their list of chats is therefore seeing the visible history, which is a different thing from what the backend systems hold. Anthropic describes its backend retention separately from chat deletion.

An accurate description of the delete action on these plans has two parts. Deleting a chat takes it out of the history that the user sees in the product, and Anthropic also retains data in its backend systems. An empty chat list confirms the first part only, so it should not be read as evidence that Anthropic holds no data sent through the Team or Enterprise plan.